**Two agents on Claude Managed Agents: one gets links pasted from tickets, the other starts from a topic with no links. Same web config for both?**

They need different tools, and `agent_toolset_20260401` lets you enable the two web tools separately. `web_fetch` reads the content of a URL, which is all the ticket agent requires:

```json
"configs": [
  { "name": "web_fetch", "enabled": true },
  { "name": "web_search", "enabled": false }
]
```

`web_search` finds pages, so the topic agent needs it enabled. Give that agent `web_fetch` too only if its job includes reading the URLs it finds. List both tools in `configs` for each agent, because a toolset entry with only its `type` enables both.